`canUseTool`, the permission callback in the Claude Agent SDK for TypeScript, receives both a `description` and an `input` for a tool call. Version 0.3.326 improved how secrets are masked in the `description`. The release left the `input` itself unchanged, so the better masking applies to the description only and should not be assumed for the values that the callback finds in `input`.